Code that rewrites history in a Claude API agent with async tools should treat several items with care. When a compaction summary is made, any call still marked `status: "running"` then, along with its latest earlier result, is risky to drop or change afterwards. A result placed ahead of a response containing a thinking block is risky to edit. So is the wait tool entry, whether added or modified. These edits, among others, can fail the prefix check of preserved thinking, with consequences that vary by model.